**Regression testing for agent configuration**

CLAUDE.md, skills and hooks steer what Claude Code does, so an edit to any of them merits the same regression testing as a code change. The way to provide it is an eval suite, prompts with pass or fail checks, that CI runs non-interactively both on a schedule and whenever that configuration changes. In GitHub Actions, the path filter and nightly cron look like this:

```yaml
on:
  pull_request:
    paths: ['CLAUDE.md', '.claude/**', 'evals/**']
  schedule:
    - cron: '0 2 * * *'
```

Claude Academy's AI-native SDLC playbook puts these triggers in its example workflow, `.github/workflows/agent-evals.yml`.